A partner at a two-person design agency sends quotes for signature through Docusign, then forgets to check whether clients have signed, and billing slips by a week. He wants sending, checking and invoicing tied together.

The `proposal-tracking` component of the Zapier for Sales plugin, available on the Claude marketplace, links these steps through Zapier. It sends and tracks PandaDoc and Docusign proposals, creates Stripe invoices once the proposals are signed, and alerts the rep in Slack. The order matters: the invoice follows the signature. The component is meant for requests such as "send the proposal" or "contract status". He could use the first phrase to get a Docusign proposal out to a client and the second to learn where it stands.